**Q: If HubSpot or another connector errors out mid-run, I assume the growth brief aborts?**

It shouldn't. The marketing-monday skill, which builds the weekly growth briefing in Anthropic's Small Business plugin, tells Claude to keep going when a connector (a link to an outside tool such as HubSpot, PayPal or Shopify) fails. The condition is that the failed connector must be named in the brief's sources line. The skill's reasoning is "A named gap is information; a silent one looks like good news." If HubSpot tickets failed to load and the brief said nothing about it, an owner could read the absence of tickets as an absence of problems. Naming HubSpot in the sources line shows that this part of the data was missing.